For data room and document management, Anthropic's `corporate-legal` plugin relies on its Box integration. Searching, reading and fetching documents is the job of its Google Drive integration, while finding discussions, reading channels and searching messages falls to Slack. Box, Google Drive and Slack are the three integrations that come with this Corporate Counsel Plugin from the claude-for-legal repository, though the MCP servers behind them must be configured separately.